Stage one of a measured Claude API latency search is agreeing the plan. The agreement covers four items: the levers (latency changes) that are in, the levers that are out and why, the budget for measuring, and the cost limit. The plan takes about a screenful and states what will run, in what order, how long it takes, the price as a range, and what there will be at the end. A user who named a budget and said not to wait has already agreed it, so the plan goes at the top of the report and work starts.